**Paint swatches, plus a paragraph of anything**

Customers of a paint retailer describe a room and get matching colors from the store's range. Marketing proposes showing Claude's full reply above the swatches, with no limit on what it says, so that shoppers can also ask about anything else on their minds.

The proposal changes the product's standing on Claude Platform, where offerings are promptable or non-promptable based on what end customers can do. A shopping assistant that returns catalog listings is non-promptable, and the reason given for the typical retail version is limited output. A shopping assistant that returns Claude's unrestricted replies alongside catalog listings is promptable, even though the listings are still on the page.

The retailer has two consistent choices: keep returning only products from its catalog and remain non-promptable, or add the unrestricted replies and classify the assistant as promptable.